**Budgeting without assuming a credit**

A budget for retried refusals on the Claude API should not count on the fallback attempt always showing cache reads in place of cache writes. That substitution is applied automatically when server-side fallback (beta) moves a request to another model, but its amount may be zero. Turns on which sticky routing skipped the first model receive nothing. Where it does apply, it is visible on the fallback attempt's `usage.iterations` entry, and its name is fallback credit.